A coffee roaster's buyer gets a weekly green-bean price brief from an agent. It arrives only when a timer on a developer's laptop fires, opens a run and sends the opening instruction. Last week the laptop was closed.

Scheduled work in Claude Managed Agents belongs in a deployment. A run of an agent is called a session, and ordinarily the developer's code starts each one with a kickoff event, either `user.define_outcome` or `user.message`. A deployment removes that per-session step entirely. The developer calls `deployments.create()` and passes two things: `schedule`, which says when the job fires, and `initial_events`, the events that each run opens with.

Every firing then creates its session autonomously. The laptop timer and the code that created sessions and sent the kickoff are no longer needed for the price brief.